**`model` is allowed to change on a fallback credit retry, so why did I get `invalid_target_model`?**

The field can change, but only to certain values. Fallback credit (beta on the Claude API) redeems a refusal's token only on a model that is a permitted fallback model for that refusal. The reason `invalid_target_model` says that the model you picked isn't one of them.

You can still redeem. Set `model` to a permitted fallback model and send the retry again with the same token before its 5-minute lifetime, counted from the refusal, runs out. Leave `system`, `messages`, `tools` and the other must-match fields as they were. Outside message threads, a token allows any number of uses in its lifetime, while a token from a message thread is single-use.